A graduate student tracking AI safety benchmarks noticed that Anthropic had stopped using one of its tests and wanted to know why. The test was Anthropic's initial prompt injection evaluation, first developed when the Claude in Chrome pilot was released. Prompt injection means hiding malicious instructions in content so that an agent acts against its user. On August 26, 2026, Anthropic reported that no attack in this evaluation succeeded against Claude Fable 5, Claude Opus 5 or Claude Sonnet 5 in the Claude Cowork harness, even without the probes and classifiers that serve as added safeguards. Anthropic took the 0% success rate as evidence that the evaluation was saturated, so it retired it. Its current evaluation uses stronger attacks sourced by professional red-teamers.